A museum audio-guide company records every delete in the Amazon S3 bucket that it holds for Claude's Enterprise Frontier Safeguards (EFS), and it wants its log filter to know which Anthropic roles can remove a file version for good.

The action to watch is `s3:DeleteObjectVersion`. The EFS CloudFormation template creates seven roles. Among the ingest, read, maintenance, media-erasure and verify roles, two hold that action. The media-erasure role has it under `media/` and `safeguards-data/media/`, and the verify role has it under `verify/` and `safeguards-data/verify/`. Maintenance gets only `s3:DeleteObject`, a soft delete, and never removes a version. Ingest and read have no delete grant at all.

To capture the deletes, the team turns on CloudTrail data events for the bucket. Each event names the role and its source identity. Lifecycle expiry does not appear in those events.